Failures that bunch together by material lot, instead of following a shift, an operator or a machine, point toward the supplier as the cause of a defect. Anthropic's Claude for Manufacturing plugin calls this pattern lot clustering and uses it as the signal in the second step of its `supplier-escape-to-alternate-source` chain. That step, which sets root cause against the supplier and not the process, runs through the skill `root-cause-capa`.